Claude Tag brings Claude into a team's Slack workspace. Claude Academy teaches it in "Introduction to Claude Tag", a course of 11 lessons and 1 quiz that takes 2.5 hours. The course covers where to hand Claude Tag work, how to steer and correct it, and the habits that help a person and their team get more from it over time.